# Glob or Grep: which search tool fits the question (Python Agent SDK)

The Python Agent SDK exposes two search tools that Claude can call, and both take an input named `pattern`. The key means something different in each.

| | `Glob` | `Grep` |
| :- | :- | :- |
| `pattern` | Glob pattern matched against files | Regular expression |
| `path` (optional) | Directory, defaulting to the current working directory | File or directory |
| Other filters | None | `glob`, `type` |

**The question is which files exist under a naming pattern.** That is a `Glob` job. The output lists the paths in `filenames`, counts the returned paths in `numFiles`, and gives the search time in milliseconds as `durationMs`.

```python
{"pattern": "*.py", "path": "/home/dev/app/tests"}
```

**The question is which files or lines match an expression.** `Grep` handles that. Its `output_mode` selects `"content"`, `"files_with_matches"` or `"count"`, and `multiline` enables multiline mode.

**Both conditions apply.** One `Grep` call covers them, because its optional `glob` key filters files by glob pattern and `type` restricts the file type.

```python
{"pattern": "import asyncio", "glob": "*.py", "output_mode": "files_with_matches"}
```

**The question is how many files match a name pattern.** `Glob` needs care here. It truncates at 100 files and flags this in `truncated`, and `numFiles` is counted after that truncation. On Claude Code v2.1.191 or later, the optional `totalMatches` gives the number of matching files before the cut, and the optional `countIsComplete` says whether that number is exact. With `countIsComplete` False, the true count may be higher than `totalMatches`.